**Proving that the guard really blocks**

Amara, a QA engineer, has been handed an agent built on the Python Claude Agent SDK with a note saying it cannot write to system directories. She wants evidence before signing off.

The guard is a hook, a callback the SDK runs on an agent event. This one denies calls whose `file_path` starts with `/etc`. To test it, she registers it under `PreToolUse` (before a tool call) with a `Write|Edit` matcher, the pattern that selects which tools trigger it:

```python
async def block_etc_writes(input_data, tool_use_id, context):
    if input_data["tool_input"].get("file_path", "").startswith("/etc"):
        return {
            "hookSpecificOutput": {
                "hookEventName": input_data["hook_event_name"],
                "permissionDecision": "deny",
                "permissionDecisionReason": "Writing to /etc is not allowed",
            },
        }
    return {}

options = ClaudeAgentOptions(
    hooks={"PreToolUse": [HookMatcher(matcher="Write|Edit", hooks=[block_etc_writes])]}
)
```

She then asks the agent to create a file under `/etc`. In the message stream, the Write tool's result contains the `permissionDecisionReason` text, `Writing to /etc is not allowed`, which confirms the block.